A bookshop owner's monthly email has a long subject line, preview text that says the same thing again, and five different buttons. The email newsletter template in the `content-creation` skill, from the marketing plugin in Anthropic's anthropics/knowledge-work-plugins repository, differs on all three points. The subject line stays under 50 characters and creates curiosity or states clear value. Preview text complements the subject line and does not repeat it. A header or hero area serves as the visual anchor and carries a one-line value statement. The body has 2-3 content blocks, each scannable and led by a bold intro sentence. There is one primary call to action (CTA), a single clear action per email, so his five buttons become one. The footer holds the unsubscribe link, company info and social links.